**Recipe: turning a whole-dollar setting into a Claude Managed Agents cap (Python SDK)**

Configuration files usually hold dollars, while the session budget of Claude Managed Agents, a hard ceiling on list cost (usage at public list rates), is expressed in cents. Passing `"25"` for a $25 limit would cap the session at twenty-five cents. A small conversion avoids that.

```python
def cents(dollars: int) -> str:
    if dollars <= 0:
        raise ValueError("cap must be greater than zero")
    return str(dollars * 100)

session = client.beta.sessions.create(
    agent=AGENT_ID,
    environment_id=ENVIRONMENT_ID,
    budget={
        "type": "limit",
        "max_list_cost": {"amount": cents(25), "currency": "USD"},
    },
)
```

Here `client` is the Python SDK client and the two IDs refer to an existing agent and environment. `cents(25)` yields `"2500"`, which is $25.00, and `cents(5)` yields `"500"`. Integer arithmetic satisfies the format: a positive whole number in a string, without leading zeros. Formatting the value as `"25.00"` would be rejected. The amount is a string precisely so that no float rounding is applied, so keep floats out of the conversion as well.

Leave headroom when choosing the number. The platform checks the cap before each model request and lets the crossing request finish, so cost can land above the cap by one request per running thread at most, or further with async tools, whose open scripts and calls can continue.

Plan for the pause too. After `stop_reason: budget_reached`, a follow-up `user.message` is a 400. Work resumes automatically only when the cap is changed or the budget is removed.